**Q: I've heard the Carta Healthcare engineers say the prompt wasn't the hard part of building Lighthouse. Is that accurate?**

Yes. Matthew Mazzanti, Software Engineering Manager at Carta Healthcare, said in Anthropic's April 8, 2026 article: "The hardest problems we solved weren't about building a perfect prompt, they were about context construction." Lighthouse is the company's Claude-based platform for turning patient records into clinical registry data. Context construction here means the pipeline that assembles the right information at runtime: the right documentation, the right timeframe and the right priority order. Mazzanti also said: "A perfectly written prompt with bad context gives bad answers. A straightforward prompt with the right context delivers the results you need."